**`auth_token`, `authToken`, `AuthToken`, and the header they share with API keys**

`auth_token` (Python), `auth_token:` (Ruby), `authToken` (TypeScript, Java, PHP), and `AuthToken` (C#) are the auth token options of the Anthropic SDKs, and they use the `Authorization` header. Under Claude API version `2026-10-21`, API keys go out in that header too, whether they come from `ANTHROPIC_API_KEY` or the client's key option. Go's key option is `option.WithAPIKey`. Java's affected inputs include the `anthropic.apiKey` system property and `apiKey` on the `AnthropicOkHttpClient`, `AnthropicOkHttpClientAsync`, and `AnthropicBackend` builders.